**After pushing a new version of Claude Desktop on 3P**

An administrator who installs a newer version of Claude Desktop in third-party inference mode (Claude Desktop on 3P) may do so while users still have the app running on their devices. The install is then followed by one more action: those open Claude Desktop apps should be restarted. If Claude keeps crashing once the new version is in place, the troubleshooting guides list that as one of their six installation and setup symptoms.